Sofia, a cloud architect, audits how her company's jobs reach the model on three clouds. She finds a downloaded key file for Google, a key ID and secret for Amazon, and an exported certificate for Microsoft. The company holds Specialized Access in Anthropic's Cyber Verification Program, which requires short-lived credentials issued and managed by each platform's native identity service.

All three finds are prohibited:

- **Google Vertex:** downloaded service account JSON key files are not permitted.
- **Amazon Web Services (Amazon Bedrock):** IAM user access key pairs (access key ID and secret access key) are not permitted. The exception is short-term Bedrock API keys that expire within 12 hours or the length of the Bedrock session, whichever is shorter.
- **Microsoft Azure (Azure AI Foundry):** API keys and exported service principal client secrets or certificates are not permitted.